**An editor who attaches the same style guide every morning**

Each time Hana starts a new conversation with Claude to edit a newsletter article, she attaches her organization's style guide again. She does this several times a day and would like the guide to simply be there.

Claude accepts uploads in two places: an individual chat, or the Files section of a project. The project's Files section is the one meant for lasting material, because files placed there serve as a persistent reference across conversations.

Hana should upload the style guide once to the Files section of a project and hold her editing conversations in that project. The article she is editing today matters to one conversation only, so it can be uploaded to the individual chat.